A worked example puts numbers on fallback credit, the Claude Messages API beta (`fallback-credit-2026-07-01`) for retrying a refused request on another model. Assume 100,000 cached tokens and a fallback model priced at $5 USD per million input tokens. Without the token from the refusal, caching them again comes to $0.625 USD. With it, the charge is $0.05 USD. These amounts describe this one case only, since the price of a cache read is not the same for every model.